**Q: I'm new to this. Someone told me Anthropic's financial-services repo has ten ready-made managed agents, each split into three workers. Is that right, and which ones are they?**

That is right. The anthropics/financial-services repository offers ten Claude Managed Agent templates: `pitch-agent`, `market-researcher`, `earnings-reviewer`, `meeting-prep-agent`, `model-builder`, `gl-reconciler`, `kyc-screener`, `valuation-reviewer`, `month-end-closer` and `statement-auditor`. Each template has three leaf workers, meaning subagents that the orchestrating agent calls to do parts of the job. In every template, only one of those three workers has the `Write` tool. In `pitch-agent`, for instance, the workers are researcher, modeler and deck-writer, and deck-writer alone holds `Write`.